# Four mistaken assumptions about Claude Enterprise administration

Each belief below concerns user management with the Admin API in a Claude Enterprise (claude.ai) organization.

**"An invite costs nothing until someone accepts it."** This is true only on plans without a seat pool. With a finite pool, an unaccepted invite in the `pending` state occupies a seat until it expires or is withdrawn.

**"Signing someone out everywhere locks them out."** The sign-out operation, in beta, terminates the member's sign-in sessions, trusted devices, and OAuth tokens for the organization. Nothing in it prevents a fresh sign-in right afterward.

**"An Admin API key dies when its creator leaves."** The organization owns the key, not the person who made it, and a key created in claude.ai has no expiry. Removing the creator ends that person's own access, and so does deprovisioning them through the identity provider, yet their keys go on working. A role downgrade changes nothing about the keys either: each stays active with the scopes that it was originally given.

**"A surviving key is harmless once the account is gone."** The secret works for anyone holding a copy. When a person who created Admin API keys is offboarded, rotate the keys in this order:

1. Create replacement keys.
2. Move every integration onto the replacements.
3. Delete the old keys.

Deletion is available in two places. One is the **Keys** section of the API settings page in claude.ai, reached through **API** under **Organization settings** (https://claude.ai/admin-settings/api-access). The other is the API keys page of admin.claude.com (https://admin.claude.com/api-keys).